**Since regulator inquiries are filed under `inbound/` in the litigation-legal plugin, there must be a triage command for them too, correct?**

Not yet, according to the plugin's `inbound/` README. The litigation-legal plugin in Anthropic's anthropics/claude-for-legal repository does count regulator inquiries among the incoming correspondence that `inbound/` holds, and its folder-naming examples include `regulator-ftc-inquiry-2026-04`. In the README's workflow table, however, the regulator inquiry row says only "future skill", with no command and no outputs listed. The two inbound types that do have commands are received demand letters (`/litigation-legal:demand-received [path]`) and subpoenas served on the company (`/litigation-legal:subpoena-triage [path]`).